**In the Claude for Government Analytics API, `total_tokens` is far bigger than `uncached_input_tokens` plus `output_tokens`. What's the difference?**

The difference is cached input. A row from `/usage` splits tokens four ways:

- `uncached_input_tokens`: input neither read from nor written to the prompt cache.
- `cache_creation`: input written to the prompt cache, split into 5-minute and 1-hour writes.
- `cache_read_input_tokens`: input read from the prompt cache.
- `output_tokens`: tokens that Claude generated.

`total_tokens` is input and output together, including input written to or read from the cache. In this shortened row, the parts add up to 6641403:

```json
"uncached_input_tokens": 297877,
"cache_creation": {
  "ephemeral_1h_input_tokens": 0,
  "ephemeral_5m_input_tokens": 458327
},
"cache_read_input_tokens": 5718706,
"output_tokens": 166493,
"total_tokens": 6641403
```